**`Role not found.` and `Group not found.` name no ID**

`Role not found.` and `Group not found.` are generic 404 `not_found_error` messages from the Claude Compliance API. Only the organization message repeats the ID from the path:

```text
The "ce86b5f3-7c16-48b3-a9f3-e1d2c4b8a0f1" organization does not exist or the requester is not authorized to access it.
```

All three mean that the `role_id`, `group_id` or `org_uuid` does not exist or has left the tree the calling key can read. Roles and groups can be deleted, and organizations can be unlinked from the parent tree. Compare the ID with the matching list endpoint and with recent activities in the Activity Feed.